Every month, the head of growth at an equipment leasing firm sees three numbers that disagree: form submissions on the WordPress site, campaign-tagged visits, and prospects the sales team marked as worth pursuing. He wants to know which of two landing page forms brings better prospects.

The `wordpress-lead-quality-attribution` skill is meant for this kind of question. It comes with WordPress Lead Generation & CRO - Automations.app, a plugin in the Claude marketplace, and it measures qualified leads from a WordPress URL using aggregate reports.

Its description lists four things it diagnoses: attribution, UTM coverage, accepted form events and CRM-qualified counts. Those correspond closely to the numbers he is trying to reconcile. The skill also compares forms or popups on qualified leads, and the plugin's listing gives its measure as qualified leads per 1,000 visitors, not just clicks or signups.